A junior analyst at a brokerage has drafted nine pages on a company's history and a single paragraph on its customers, and her senior reviewer asks her to rebalance the draft. She needs a page budget for the background material in a first report on a stock.

The equity research initiation report template supplies one. It is part of the initiating-coverage skill in the equity-research plugin of Anthropic's anthropics/financial-services GitHub repository. Its "Company 101" block runs across pages 8-19, and it sets these lengths for four of the parts inside it:

- Company History: 2-3 pages
- Management & Ownership: 2 pages
- Core Technology/Products: 2-3 pages
- Customers & Distribution: 2-3 pages

By that budget, her history should shrink to three pages at most, while customers and distribution should grow to at least two.